**Quick curl for listing a plugin's versions in Claude Enterprise?**

Here is a List Plugin Versions call against Anthropic's Plugins API:

```bash
curl https://api.anthropic.com/v1/organizations/plugins/$PLUGIN_ID/versions \
    -H 'anthropic-version: 2026-10-21' \
    -H "Authorization: Bearer $ANTHROPIC_API_KEY"
```

Set `PLUGIN_ID` to the Plugin's `plugin_`-prefixed ID. Set `ANTHROPIC_API_KEY` to an Admin API key with the `read:plugins` or `read:org_audit` scope, or to a Compliance Access Key with `read:compliance_org_data` (accepted only while the Compliance API is enabled). The `anthropic-version` header is needed here because the request does not send the optional `anthropic-beta: ce-plugins-2026-09-01` header. A key with no organization of its own must also add the `organization_id` query parameter. Organizations with HIPAA readiness enabled cannot use this API.